**How to connect to Zoom RTMS and stay connected**

These steps follow the JavaScript examples for Zoom RTMS (Realtime Media Streams) in the Zoom plugin, found in Anthropic's `knowledge-work-plugins` repository.

**Before starting,** confirm the plugin's three prerequisites: RTMS enabled as a feature on the app, a webhook endpoint and a WebSocket client. The examples use the `ws` library as the client.

**Step 1: catch the start event.** The handler reads three payload fields, connects to the first server URL and answers with status 200.

```javascript
app.post('/webhook', (req, res) => {
  const { event, payload } = req.body;
  if (event === 'meeting.rtms_started') {
    const { server_urls, stream_id, signature } = payload;
    connectToRTMS(server_urls[0], stream_id, signature);
  }
  res.status(200).send();
});
```

**Step 2: authenticate on `open`.** Inside `connectToRTMS(url, streamId, signature)`, the client sends a JSON message once the socket opens.

```javascript
ws.on('open', () => {
  ws.send(JSON.stringify({
    type: 'auth',
    stream_id: streamId,
    signature: signature
  }));
});
```

**Step 3: route messages.** Each incoming message goes through `JSON.parse(data)` and then to `handleRTMSMessage`. That function switches on `message.type` and calls `processAudio` for `'audio'`, `processVideo` for `'video'` and `processTranscript` for `'transcript'`.

**Step 4: plan for disconnects.** The plugin's `RTMSClient` class retries when the socket fires `close`, using exponential backoff, a wait that doubles with each attempt.

```javascript
this.ws.on('close', () => {
  if (this.reconnectAttempts < this.maxReconnectAttempts) {
    const delay = Math.pow(2, this.reconnectAttempts) * 1000;
    setTimeout(() => this.connect(), delay);
    this.reconnectAttempts++;
  }
});
```

`maxReconnectAttempts` is 5. When a connection opens, the class sets the counter back to 0 and calls `this.authenticate()` again.